**My PDF viewer shows one page too many for Claude citations**

*Experienced dev, new to citations on the Claude API. I render every page from a PDF citation's start number through its end number, and the last page is never relevant. I also assumed everything counts from zero. What are the rules?*

End values are exclusive for every document type, so the final number marks the first position outside the citation. The starting base differs:

| Document type | Location unit | Counts from | End value |
| --- | --- | --- | --- |
| Plain text | Characters | 0 | Exclusive |
| PDF | Pages | 1 | Exclusive |
| Custom content | Blocks in the document's `content` list | 0 | Exclusive |

A PDF range of 3 to 5 therefore covers pages 3 and 4. A custom content range of 0 to 1 covers just the first block you supplied.